Three habits stop working when an application reaches Claude Sonnet 5.6 through the Messages API: switching thinking off, requiring the model to call a tool, and rewriting earlier turns of the conversation. The last two produce errors, and thinking cannot be disabled at all. Alongside them, the default effort level, which sets how much the model thinks, falls from `high` to `medium`, while input and output prices hold steady. That combination describes the move from Claude Sonnet 5 (`claude-sonnet-5`) to Claude Sonnet 5.6.